**Where a token vault credential sign-in was completed**

A token vault credential sign-in can finish in either of two places: at an administrator-provided authorization server, or at a tool server the organization never registered as a connector. Anthropic's Compliance API labels the first case "authorization_server" and the second "mcp_server". Look for the label on connection events in the activity feed (GET `/v1/compliance/activities`), not on disconnection events: `integration_user_connected` can carry it, while `integration_user_disconnected` does not define it. The field is named `token_vault_connect_mode`, and it may be absent or null.